Because a credit risk classifier reads only numbers, the qualitative signals that underwriters weigh must be quantified before the model can use them. Gathering such evidence without Claude might take three or four rounds of phone calls with a loan applicant. One lender's plan is to call Claude through the API to read applications, extract those signals, and tag and quantify them, beginning with historical applications and later covering each new one. This is the underwriting co-pilot that Pacific Community Ventures had in early development when its Claude case study was written.